**Where a credit came from decides if an app's requests can spend it**

Before linking your Claude organization to a vendor's app, check the origin of your balance. Credit from an Anthropic partner, VC, or startup program isn't eligible for requests that the app charges to you. Nor are the API credits issued monthly with a Claude Max, Ultra, or Team plan. Credit purchased in the Claude Console, or invoiced billing, does cover them. The exclusion applies to Linked billing, the beta Claude Platform OAuth feature behind those charges.